`/disable` in the legal-builder-hub plugin, from Anthropic's claude-for-legal GitHub repository, also serves as the way to re-enable a skill. A community skill is disabled by a rename, from `SKILL.md` to `SKILL.md.disabled`. Running the command a second time with the same skill name undoes it:

```
/disable [skill name]
```

The workflow in `skill-manager`, the reference skill that `/disable` relies on, recognizes that the named skill is already disabled and flips the rename back.